**Comparing the Messages API with Managed Agents: who is responsible for enabling thinking between tool calls in each?**

Neither asks you to enable it as a separate feature, because interleaved thinking (reasoning between tool calls) is part of adaptive thinking in both. The difference is in how firm the setting is. The Messages API has it on by default. Managed Agents sets adaptive thinking itself, so interleaved thinking is always on there. A Python Messages API request for `claude-opus-5-6` can use this argument to make the reasoning readable:

```python
thinking={"type": "adaptive", "display": "summarized"}
```

Claude Opus 4.5 and Claude Haiku 4.5 are exceptions: they interleave only as a Messages API beta, with the deprecated extended thinking and a beta header.